**`claude_code.tool` span and its children**

`claude_code.tool` wraps each tool invocation in a Claude Agent SDK trace. It has child spans for two phases of the call. `claude_code.tool.blocked_on_user` covers the permission wait, and `claude_code.tool.execution` covers the execution itself. These spans are exported when `CLAUDE_CODE_ENHANCED_TELEMETRY_BETA=1` is set. Since tracing is in beta, the names and attributes may change between releases.